**Where an uploaded Plugin ends up**

By default, a Plugin uploaded through the Claude Plugins API (Claude Enterprise only) lands in the organization's library marketplace. The organization owns that marketplace, its type is `manual`, and it comes into existence the first time it is used. Another destination is possible if the organization owns it and it is also `manual`; a marketplace whose Plugins are synchronized from a repository does not qualify. To choose one, the Create Plugin request (`POST /v1/organizations/plugins`) passes its `marketplace_`-prefixed ID in the optional `marketplace_id` field.